**How to post a review to GitHub with `/code-review --comment`**

By default, the `/code-review` command from the code-review plugin in anthropics/claude-plugins-official keeps its results local. The `--comment` argument changes that.

```bash
# Terminal output only
/code-review

# Also post to the pull request
/code-review --comment
```

**Read the terminal summary first.** Both forms print each issue with a brief description, or "No issues found. Checked for bugs and CLAUDE.md compliance." for a clean result. Without `--comment`, no GitHub comment is posted.

**Expect one of two outcomes with the flag.** A clean review produces a summary comment sent with `gh pr comment`. A review with issues produces inline comments. Both routes are among the few tools that the command's `allowed-tools` setting permits: `gh pr comment` alongside `gh pr diff`, `gh pr view`, `gh pr list`, `gh issue view`, `gh issue list` and `gh search`, plus the MCP tool `mcp__github_inline_comment__create_inline_comment`. Web fetch is ruled out in favor of the gh CLI.

**Know how inline comments are prepared.** Claude is instructed to draft a private list of planned comments, which is never posted, and then to call the MCP tool with `confirmed: true`. Duplicates are forbidden, so each unique issue gets ONE comment. Every comment cites and links its basis, such as the CLAUDE.md guideline file in question.

**Check whether a suggestion block is attached.** A committable suggestion accompanies only small, self-contained fixes, and only when committing it fixes the issue entirely. Fixes of 6+ lines, structural changes and changes spanning multiple locations are described in words without a block. When follow-up steps are required, no committable suggestion is left.